A designer has uploaded a reference file to an artifact and wants Claude Code to read it. She copies the file's address as the artifact's page displays it and pastes it into her prompt. A colleague, meanwhile, typed out his own variation of the address and got an error.

The Artifact tool, which Claude Code uses to work with artifacts, handles her case. Claude Code 2.1.327 (November 17, 2026) improved it to read an uploaded file by the address that the artifact's page shows.

Other forms still fail, which explains the colleague's result. Most of those failures come with a message that says to read uploads one per call, by id. That leaves two routes: give Claude the address exactly as the page shows it, or have each upload read in its own call using its id.